One Activity Feed record of a Claude Tag domain entry tells you how the entry looked once the change was done. Learning which values differ from before takes a second record, the prior one with a matching `rule_id`, and even the pair won't reveal reworded path patterns or path prefixes. The event types that work this way are `ccr_agent_proxy_rule_created`, recorded when an entry is added, and `ccr_agent_proxy_rule_updated`, recorded when an entry changes. The Claude Tag API is in beta, and access is restricted to Claude Enterprise organizations.